**`shown_at_sign_in` on `org_idp_connection_updated`**

`shown_at_sign_in` is an optional boolean-or-null field on the `org_idp_connection_updated` activity of the Claude Compliance API (GET `/v1/compliance/activities`). It says whether the sign-in page offers the identity provider connection after the change. The field is set only when the activity's `action` is `shown_at_sign_in_changed`. An excerpt in which the connection is no longer offered:

```json
{
  "type": "org_idp_connection_updated",
  "action": "shown_at_sign_in_changed",
  "shown_at_sign_in": false
}
```